**An export that stops too early**

Tomás maintains a nightly Python job that exports members' saved Claude instructions. His loop quits whenever a batch holds fewer rows than he asked for, and some members never show up in the file.

That stopping rule is wrong for the Claude Compliance API's `GET /v1/compliance/organizations/{org_uuid}/user_preferences` endpoint (beta, Enterprise organizations only). The server bounds the work it does per request, so a page may hold fewer than `limit` rows, or none at all, without being the last page. The real end signal is a `next_page` value of `null`.

```python
import os, requests

url = f"https://api.anthropic.com/v1/compliance/organizations/{os.environ['ORG_UUID']}/user_preferences"
headers = {
    "anthropic-version": "2026-10-21",
    "Authorization": f"Bearer {os.environ['ANTHROPIC_COMPLIANCE_API_KEY']}",
}
params, rows = {"limit": 100}, []
while True:
    body = requests.get(url, headers=headers, params=params).json()
    rows.extend(body["data"])
    if body["next_page"] is None:
        break
    params["page"] = body["next_page"]
```

This version continues past short and empty pages.